**Q: I'm skeptical that adding a few bullet points to a prompt does much. Has anyone measured it?**

There is a measured example in the Claude Academy course Building with the Claude API. A meal planning prompt was tested, and adding output guidelines raised its evaluation score from 3.92 to 7.86. That more than doubled the score.

The change was simple: the prompt told Claude exactly what elements to include. Output guidelines are a list of qualities the response should have, and here there were six of them, such as showing protein, fat and carb amounts and listing all portion sizes in grams. The numbers come from that one meal planning test, but they show how large a difference specificity can make.